`jwks_uri` is the discovery document field that tells an app using signing in with Claude (beta) where to fetch the signing keys, which should not be hardcoded. The relevant addresses are:

```
discovery document: https://identity.anthropic.com/users/.well-known/openid-configuration
issuer:             https://identity.anthropic.com/users
jwks_uri:           https://identity.anthropic.com/users/jwks.json
```

An app reads the discovery document at the first address, finds the `issuer` and `jwks_uri` values there, and retrieves the keys from the `jwks_uri` location.